**Does the fallback model see everything the first model produced?**

*With server-side fallback (beta) on the Claude API, my stream got refused halfway. All the earlier blocks are still in `content`, so I figured the second model read them all before continuing.*

It reads less than that. After a refusal partway through a stream, the fallback model continues from the first model's `text` blocks only. Blocks of other types remain in `content`, where you can see them, but the fallback model doesn't read them. A block's presence in the response is no evidence that it shaped the rest of the answer.

One condition changes the picture of what you receive. If the request enables Resumable Messages, a different set of rules decides which blocks stay in `content`.